A primary school teacher is planning her spending for the month and cannot remember the date of her next loan instalment to Bajaj Finance. She has added the lender's connector to Claude and wonders what she needs in order to get in and what to type once she does.

The Bajaj Finance connector for Claude signs users in securely with their registered mobile number. After signing in, she asks in everyday language. To find the date, she can write "When is my next EMI due?", where EMI means the instalment on her loan. If she also wants to check her card before a purchase, she can ask "How much limit is left on my EMI Card?" Questions of this kind work because the connector was built to answer in plain language, and she does not have to log into the Bajaj Finance app or website.